**Q: My dispatcher reads `input.action` from computer use tool calls. On `computer_toolset_20260801` that field is missing. Where did it go?**

It moved up to the block's `name`. On earlier versions of Claude's computer use tool, such as `computer_20251124`, a click looked like this:

```json
{
  "type": "tool_use",
  "id": "toolu_01A9r5kQm2LxWc7vT3nZ4bJs",
  "name": "computer",
  "input": { "action": "left_click", "coordinate": [500, 300] }
}
```

With the toolset, each action is its own member tool, and the block carries `toolset_name`:

```json
{
  "type": "tool_use",
  "id": "toolu_01A9r5kQm2LxWc7vT3nZ4bJs",
  "name": "left_click",
  "toolset_name": "computer",
  "input": { "coordinate": [500, 300] }
}
```

Route on `name` and `toolset_name` in combination. Only `action` leaves the input; other fields, such as `coordinate`, stay as they were.